An event-planning assistant gains abilities as a chat goes on: looking up venues online, opening a caterer's page, and calling in-house functions for budgets and guest lists. Its developer wants to know which of these additions will cost cached work.

On the Claude API's prompt cache they fall into two groups. The web search and web fetch tools invalidate the system and messages caches whenever they are enabled or disabled. Tools discovered through the tool search tool preserve the prefix cache: a tool deferred with `defer_loading` stays out of the prefix, and on discovery its definition is appended to the conversation history as a `tool_reference` block.

So the developer fixes web search and web fetch on or off for the whole conversation, and defers the budget and guest-list functions for Claude to find. On models with preserved thinking, adding web search mid-conversation can also cause a 400 error when thinking blocks are sent back.